**Continuing through a long web page (TypeScript Agent SDK)**

When Claude wants to read further into a lengthy page, it skips a number of characters counted from the beginning of the page. That count is the `offset` field, available from Agent SDK v0.3.290, on the `WebFetch` tool, which retrieves a URL's content and has an AI model process it. Both `url` and `prompt` are mandatory in every call:

```typescript
const input: WebFetchInput = {
  url: "https://example.com/changelog",
  prompt: "List the breaking changes",
  offset: 50000,
};
```